An admin at a meal-kit company registered a Google Cloud bucket with a typo in its name. The stray entry now sits in the Claude Console, and she wants it gone but isn't sure what removing it does to her cloud project.

The entry is a storage destination, Anthropic's record of a bucket for customer-owned storage in Enterprise Frontier Safeguards (in beta). A destination that shows **Needs setup** or **Ready** can be deleted in the Console: find it under **Storage destinations**, open its row menu, and select **Delete**.

Deleting it leaves Google Cloud as it was. If the bucket was already created, it stays in your project, and so do Anthropic's grants. Timing matters, though: once you save or create a workspace with the bucket selected, you can't delete the storage destination.